REVIEW.md in anthropics/anthropic-sdk-python has a repository-specific rule on redundant checks. It reports as Important an `isinstance`, `None` or `callable` check for a case that the value's type already rules out, where the diff widens the annotation or adds one of these suppressions to keep the check:

```
reportUnnecessaryIsInstance
reportUnnecessaryComparison
```

The exception is a value that would be a security problem if it were wrong.